**I was about to take my MCP Tasks proposal to the Agents WG, since they own Tasks. That's still right, isn't it?**

That information is out of date. On 2026-10-16, the Tasks scope and its leads moved from the Agents WG to the group that had been called the Triggers and Events WG. The same change renamed that group the Tasks and Events WG. Tasks, the Model Context Protocol's (MCP) foundation for durable asynchronous execution, therefore falls under the Tasks and Events Working Group, whose scope includes evaluating proposed changes to the Tasks lifecycle.